For a receiver to get agent tokens from a self-hosted Claude Managed Agents server, describe it with two fields. `audience` holds a URL, and `urls` holds the URL prefixes of that receiver's MCP servers. Each receiver gets its own entry, and the list has no default value. The entries can't be supplied through an environment variable. They belong in the server's YAML settings file, under `agent_identity.direct.audiences`.